The customer IDs look right, they start with `uprof_`, and they match the database, yet a construction-bidding tool gets errors whenever it sends them through its Microsoft Foundry resource.

These IDs identify user profiles, the records that let Anthropic tell each end customer's traffic apart. A Microsoft Foundry deployment hosted on Anthropic checks the ID on every request and returns a `400` error of type `invalid_request_error` when the check fails. A malformed ID is one cause. The cause specific to these deployments is a missing link: the organization that holds the Foundry resource isn't linked to the organization that created the user profile.

With the format ruled out, the developer should identify both organizations and confirm that they are linked. The different-organizations case, where an account team shares user profiles between organizations, describes platforms outside Microsoft Foundry.